**Tools are just side metadata, right? I figured adding one to my Messages API request wouldn't touch the cached conversation.**

That assumption is wrong. The `tools` array comes first in the cached prefix, so any edit to it, whether adding a tool or removing one, invalidates the prompt cache for the entire conversation.

Mid-conversation tool changes exist for this case. They let you change which tools Claude can use between turns while the prefix stays intact: the `tools` array is left alone, and `tool_addition` or `tool_removal` blocks inside a `role: "system"` message do the switching. The feature is in beta, requires the `inline-tools-2026-09-15` or `mid-conversation-tool-changes-2026-07-01` beta header, and runs on the models that support mid-conversation system messages, such as `claude-opus-5-6`.